**`{"type": "adaptive"}` unlocks `xhigh`, `max` and per-turn effort**

`thinking: {"type": "adaptive"}` is the value to send when a Claude model limits effort with thinking off and the application needs more range. With it, `xhigh` and `max` effort can be used, and effort can change between turns. Omitting the `thinking` field (`Thinking` in C# and Go) is an equally valid fix.

```json
{
  "thinking": {"type": "adaptive"},
  "output_config": {"effort": "xhigh"}
}
```

The 400 messages end in "enable thinking", yet `"enabled"` is rejected by these models.